**`continue_unthreaded` inside the beta tool runner**

`continue_unthreaded` is the mode of the message thread that Anthropic's beta tool runner uses. Message threads (beta) keep a Claude conversation on the server so that requests send only new messages, and the runner adopts one by default in SDK releases that ship the thread helper, on platforms supporting threads. In this mode a `thread_unsupported_request` error does not stop the run. The runner sends the failed turn a second time with no `thread` field, then leaves `thread` out of every turn that remains.